A game studio lets its dialogue-generation service on Azure call Claude. The developer's access rule checks the company's tenant and the intended application, which seemed enough until an unrelated build agent also obtained Claude credentials.

In Workload Identity Federation, a federation rule matches the claims of a Microsoft Entra token before Anthropic issues an access token. Every identity in the Entra tenant can request a token for the registered Claude API audience, so `audience` and `tid` (the tenant ID) alone do not single out a workload.

A rule that has no match on `oid` (or on the client ID claim, `azp` or `appid`), or that uses a wildcard or partial-GUID `subject_prefix`, authorizes every managed identity and service principal in the tenant. The studio should add `claims.oid` with the dialogue service's full managed identity object ID.